**Our cache hits on Claude dropped overnight and nobody knows why. How do we find the cause?**

Start with Claude Console, which provides prompt cache diagnostics, including the reasons for cache misses. It can compare consecutive requests and identify exactly where the prompt prefix diverged. There is also a cache diagnostics API, which tells you exactly where two requests diverged when hits drop unexpectedly. The point of divergence matters because reads from Claude's prompt cache, the saved state of a previously processed prompt, must be byte-exact across the full span of the prompt. Anthropic advises monitoring the prompt cache hit rate carefully.